A partner at an accounting firm has written procedures for nearly every job, but his accountants spend their hours following the steps and have little time left to talk with clients. He asks whether the steps themselves can be done by something else while his people keep the judgment.

Meridian Connector for Xero, a plugin in the Claude marketplace for delegating work to Meridian Starter from Claude or Cowork, describes this division of labor. According to its listing, a firm turns its procedures into reusable checklists, keeps client context with the work, and has its agent carry out the steps in the client's books. The listing says the accounting team can then focus on three things: reviewing the work, resolving exceptions and advising clients. In the partner's case, the written procedures are the starting material for the checklists, and his accountants remain the reviewers.